**Which litigation-legal command fits the task?**

The litigation-legal plugin in the GitHub repository anthropics/claude-for-legal offers six commands that its `cold-start-interview` setup skill lists as the things it does best. The situation at hand determines the choice.

**Setup just finished and no task is obvious.** The setup skill suggests `/portfolio-status` as the first command, because it shows at a glance where the portfolio sits and needs zero input to try. Under its full name, `/litigation-legal:portfolio-status`, it rolls up risk distribution, upcoming deadlines and stale matters across the active portfolio.

**A new matter has opened.** Use `/litigation-legal:matter-intake`. It asks uniform intake questions, writes matter.md and history.md, and appends to the portfolio log.

**Someone has sent a demand.** `/litigation-legal:demand-received` triages an inbound demand. It provides an options analysis and a portfolio cross-check, and it hands off to matter intake if the demand graduates to a matter.

**A demand needs to go out.** The drafting command is `/litigation-legal:demand-draft`. It applies a privilege / FRE 408 gate, produces .docx output, supplies a post-send checklist and offers to create a matter.

**A deposition is coming.** `/litigation-legal:deposition-prep` builds an outline of documents, topics, impeachment and exhibits, tied to the case theory.

**A legal hold must be issued or renewed.** With `/litigation-legal:legal-hold`, the plugin drafts the hold memo, updates the log and schedules a refresh.

The two demand commands are easy to confuse, and direction tells them apart: `demand-received` handles a demand coming in, while `demand-draft` prepares a letter going out. The plugin's README states that every output is a draft for attorney review rather than a legal conclusion.